**I'm writing a browser driver for Claude in TypeScript and I like arrow-function class fields. Any gotchas before I start?**

There are two, and your preferred style is one of them. In a TypeScript subclass of `BetaAbstractBrowserToolset20260801`, the beta browser toolset class in Anthropic's SDK, the members (browser actions such as `navigate` and `screenshot`) have to be ordinary class methods. The SDK looks for them on the prototype, which is why arrow-function fields are the wrong form.

The second is a spelling rule. The member that is called `type` is written `type_`, with a trailing underscore, in your TypeScript class.